A site reliability engineer returns to his terminal and finds that Claude Code was stopped from running a command he actually wanted. A few stopped actions later, it has begun asking him for permission, which it wasn't doing earlier.

Both symptoms come from auto mode, the Claude Code permission mode in which a classifier model checks actions before they run. When auto mode blocks an action, the action appears under **Recently blocked** in `/permissions`. He opens `/permissions` in the session, finds the command there and approves it, so Claude may retry.

The return of prompts is built in. After three blocks in a row, or twenty in total, auto mode pauses and goes back to asking him. If the same routine action keeps getting blocked, he can add it to `autoMode.allow` in `~/.claude/settings.json`, keeping `"$defaults"` in the list, instead of approving it each time.